The numbers refuse to reconcile for an analyst at a vending-machine operator. She counts more unrated rows on the vendor's security page than her export script puts in its unrated bucket.

Her script filters the Claude Compliance API's Security posture results on `rating` `descriptive`, which catches three of the four statuses that the Security posture page labels Descriptive:

- `descriptive`: an information-only control, reported and not rated. Its attestations (sign-offs) are never shown.
- `not_applicable`: the control does not apply to the organization.
- `not_evaluated`: the setting, or another setting that decides whether the control applies, could not be read.
- `attestation_not_enabled`: a manual control that nobody can attest to.

The fourth is the exception, because its `rating` is `not_attested`. This Python test follows the page's label:

```python
def shown_as_descriptive(control):
    return (control["rating"] == "descriptive"
            or control["status"] == "attestation_not_enabled")
```